An empty `data` list from a filtered Claude Rate Limits API call can be the expected result. It says nothing about what the Files API, the Skills API, or the Token Counting API allows, because both list endpoints (organization and workspace) leave out those APIs' limits. The matching filter values `files`, `skills`, and `token_count` are accepted anyway and come back empty. They sit beside `web_search`, `batch`, and `model_group` in the full set of values allowed for the `group_type` query parameter. In Python:

```python
import anthropic

client = anthropic.Anthropic()
rate_limits = client.organization.rate_limits.list(group_type="files")  # no entries
```